Most JWT middleware, by default, rejects v1.0 Entra access tokens, which can be recognized by an issuer (`iss`) without `/v2.0` and the absence of `preferred_username`. A backend behind the Claude Office add-in receives tokens of that kind if the customer's Entra app uses Expose an API but never sets its token version. The fix in the claude-for-msft-365-install plugin is one line in the app Manifest, needed only when Expose an API was set up: `"accessTokenAcceptedVersion": 2`.